The Fullstory connector for Claude handles questions such as where checkout is leaking, why a metric moved, or how to reproduce a bug, according to its Claude marketplace listing. Given such a question, Claude discovers the product's pages and elements, computes the metric or funnel, and opens the sessions behind the drop. The listing adds that every answer links to Fullstory, so the user can check the work in 1 click.